`code_execution_20260521` is a version of the Claude API's code execution tool, released on June 11, 2026. It states the 90-second per-cell execution time limit in the tool description that Claude reads. Because the limit is disclosed there, Claude can budget long-running cells against it. No beta header is required. The version string is the value of the tool's `type` field:

```json
"type": "code_execution_20260521"
```